`CLAUDE_PID` carries Claude Code's own process ID. Claude Code v2.1.214 or later sets it in the subprocesses it spawns, which are Bash and PowerShell tool commands and hook commands. Your scripts can read it to identify or signal the parent Claude Code process deliberately. On Linux, the Bash tool's shell integration relies on it to refuse a `pkill` pattern that would match the Claude Code process itself.

```bash
echo $CLAUDE_PID
```